A building-management agent pushes firmware to hundreds of thermostats, but only after a slow compatibility check. The developer wants the agent to stay responsive while the check runs.

With async tools on the Claude API, on a model that supports them, a custom tool call turns async when its first `tool_result` has a `status` of `running`:

```json
{
  "type": "tool_result",
  "tool_use_id": "toolu_01",
  "content": "Started job 12. The compatibility check is still running.",
  "status": "running"
}
```

Any other calls in that response get their answers in the same message, and `tools` must include the wait tool.

There is a hazard here. While the check is in progress, Claude can call a risky tool before the check has passed, just as it could with a deploy or a payment. The rollout handler therefore has to verify in its own code that job 12 passed, and refuse the rollout otherwise.